A literary agent wants an assistant to compare two drafts of a novel and explain how small wording changes shift a character's motives. Her developer proposes saving money by letting a small model read the drafts and pass summaries to a large one. That is the orchestrator pattern in Claude Managed Agents (beta API): a frontier model plans and synthesizes without touching the raw material, and cheap workers read it and return distilled findings. It is a poor fit here. When a task needs frontier judgment on the raw material itself, as in subtle document analysis rather than fact-finding, a cheap reader may summarize away exactly what mattered. The frontier model should read the drafts itself. The split suits fact-finding work, such as checking many facts against authoritative web pages.